**Getting a machine-readable plugin validation report**

A script or other program that needs to read the result of validating a Claude Code plugin is served by a report in a machine-readable format. That option arrived on September 2, 2026, with Claude Code version 2.1.259. The validation command is `claude plugin validate`, and the flag that was added to it for this output is `--json`.